Next year's roadmap for a fitness-coaching app has an unscheduled line that reads "swap models eventually." The developer who maintains the app keeps a hand-edited note of which Claude versions are getting old, pieced together from announcements, and isn't sure the note is still right.

The "Model deprecations" page on Claude Platform can replace that note. It gives the lifecycle status and the retirement commitments for every Claude model:

https://platform.claude.com/docs/en/about-claude/model-deprecations

The app runs on Claude Opus 5, whose status is Active (legacy). That model was released on July 24, 2026, and its retirement is not sooner than July 24, 2027. It remains available, though Anthropic suggests considering a migration to Claude Opus 5.6, the current Opus model. With the commitment in hand, the developer can put a date on the roadmap item and check the same page for any other Claude model the app adopts.